`CreateFile`, `GetFile`, `ListFiles`, and `DeleteFile` are the Files API actions on Claude Platform on AWS, and an IAM policy meant only for files should enumerate them:

```text
aws-external-anthropic:CreateFile
aws-external-anthropic:GetFile
aws-external-anthropic:ListFiles
aws-external-anthropic:DeleteFile
```

The shortcut `aws-external-anthropic:*File` errs both ways. It omits `ListFiles`, whose ending is "files". Since IAM matches action names case-insensitively and "Profile" ends in "file", it also pulls in `CreateUserProfile`, `GetUserProfile`, `UpdateUserProfile`, and `DeleteUserProfile`.